# Code review: a hand-written `.mcp.json` for Claude Code

The pull request adds `.mcp.json`, the project-scope file in the repository root that lists Model Context Protocol (MCP) servers for Claude Code. The author reports that nothing changed after saving it.

```json
{
  "mcpServers": {
    "claude-code-docs": {
      "type": "http",
      "url": "https://code.claude.com/docs/mcp"
    },
    "playwright": {
      "type": "stdio",
      "command": "npx",
      "args": ["-y", "@playwright/mcp@latest"]
    }
  }
}
```

**Comment 1: restart before testing.** Both entries are well formed. Claude Code reads this file at session start, so a session that was already open won't reflect your edit. Exit and start a new one.

**Comment 2: confirm that it parses.** If a later edit breaks an entry, Claude Code skips that entry and still loads the others, which is easy to miss. Run `claude mcp list` and look for a parse warning. It names the offending field.

**Comment 3: check your earlier answer to the approval prompt.** You mentioned rejecting these servers when Claude Code first asked about them. Reset the project approvals and restart to see the prompt again:

```bash
claude mcp reset-project-choices
```

**Comment 4: plan for the next server.** The description says that a server needing an API key comes next. A connected status isn't enough to verify that one. Run `/mcp`, select the server, and look at its tool list. An empty list means the server started but registered no tools, usually because a required environment variable is missing. Put the variable in the `env` field of the server's entry in this file, or pass `--env KEY=value` when using `claude mcp add`. The server's documentation lists the variables that it needs.